Late in the day, a freelance web developer wipes the long coding chat he has been using to track down a bug in a client's checkout page. He didn't mean to, and he has already closed and reopened the app before realizing how much of the discussion he still needs. In the Claude desktop app, that mistake can be reversed. A user who clears a coding conversation by accident can undo the clear and get the conversation back, and the undo still works after the app has been restarted. Anthropic shipped this in the week of December 7–11, 2026, and listed it among the changes for developers in its changelog post of December 12, 2026.